BitsEvolve is a closed-loop evolutionary optimization harness that Datadog built in September 2025. In it, a council of models generates code variants, and a cascade of benchmarks, tests and production observability decides which variants survive. Its bottleneck turned out to be that feedback loop, because evolution is only as good as the environment it adapts within, as a July 2026 claude.com article put it.